**How to build and ship an API integration with Claude Code**

These steps follow Anthropic's October 27, 2025 article "How to integrate APIs seamlessly." Claude Code is Anthropic's agentic terminal tool, and the article recommends it when an integration spans multiple services or needs error handling across a codebase.

1. Install Claude Code.

```
npm install -g @anthropic-ai/claude-code
```

2. Launch it from inside the project.

```
claude
```

3. Have it build the client. The article says Claude Code analyzes API specifications, creates typed clients that match the project's patterns, and implements retry mechanisms with utilities the project already has.

4. Ask for the authentication flow. Claude Code, the article states, handles OAuth2, JWT validation and API key rotation without hardcoded credentials, and it can suggest implementations that use environment variables and fit the team's existing secret management approach. One sample prompt is "Build OAuth2 flow for Google Calendar with automatic token refresh".

5. Ask it to generate and run tests for edge cases. The article's sample requests are "Create tests that reproduce this rate limit scenario", "Generate contract tests for schema validation" and "Run tests for authentication refresh during long operations".

6. Once the tests pass, hand over the release step.

```
> Commit these API changes and open a PR
```

In response, according to the article, Claude Code writes descriptive commit messages and a clear pull request description that links the changes and the test coverage.